**Q: Building a live transcription product. Start with chunked mic uploads to Zoom Scribe?**

Not as your first choice. The `scribe` skill in the partner-built Zoom plugin for Claude says not to choose the browser-microphone pattern first for a true live-transcription product. That pattern sends a `MediaRecorder` chunk every 5 seconds as an ordinary fast-mode file upload, so it is pseudo-streaming over repeated uploads. The skill says it is best kept as a lightweight demo or a constrained fallback. When the requirement is truly live media stream ingestion or lower-latency continuous audio, the skill routes the work to `rtms` instead of `scribe`.